A newsletter publisher keeps a small server alive for one purpose: once a week it starts an agent run that drafts the next issue. The developer would like to retire that server.

A deployment in Claude Managed Agents (beta) fires sessions, which are runs of a stored agent, on a schedule. The CreateDeployment body requires `agent` and `environment_id`. The `agent` field takes the same shapes as on CreateSession: a string ID, a versioned `agent` object, or `agent_with_overrides`. The body also takes `name`, `async_tools`, `initial_events` and `schedule`.

```json
{
  "name": "Weekly newsletter draft",
  "agent": "agent_abc123",
  "environment_id": "env_abc123",
  "async_tools": { "type": "enabled" },
  "initial_events": [
    { "type": "user.message", "content": [{ "type": "text", "text": "Draft this week's issue." }] }
  ],
  "schedule": { "type": "cron", "expression": "0 20 * * 5", "timezone": "America/New_York" }
}
```

In Python and TypeScript the call is `client.beta.deployments.create`.